Volunteer referees in an amateur soccer league ask an app questions like "Can a suspended player sit on the bench?" To be safe, the developer includes the full league rulebook in every Claude API prompt, although a typical answer depends on a single chapter.

A large reference document that rides along in every prompt can move behind a tool or a skill. Claude then goes looking for the part it needs, and the whole rulebook stops being sent with each question.

Two conditions argue for leaving the document in the prompt. One is that each call needs most of the text, as a check of a full match report against every rule might. The other shows up in the eval: misses on cases that hinge on rules the model has to go looking for. If accuracy drops there, the developer reverts the change and records why.